**Q: We have a long list of feature ideas. Which kinds actually make sense as an MCP App inside Claude?**

Pick the ones that a user can finish without leaving the conversation, since that is where an MCP App (an interactive interface in Claude's chat flow) works best. Strong candidates are:

* Tasks that fit naturally into conversation, such as data analysis, document review, or project coordination
* Communication and collaboration context, such as message search results, conversation threads, or team member profiles
* Tasks with a clear start and end, such as booking, ordering, or scheduling
* Information that users can act on immediately
* Functionality that meaningfully extends what Claude can do

A scheduling step or a set of message search results fits this list well.